"Entry cell" is the name for the starting point of an eval-driven cost search on a Claude-powered app. The search walks a grid whose cells pair a Claude model tier with an effort level, and it enters at the highest cost-plausible new-generation tier, set to low effort. One bounded probe there reveals the workload's regime. Of two measured migrations, the ordinary workload cleared the pre-registered quality floor at this cell and the frontier-hard workload missed it. The regime decides whether upgrading the model is a cost lever or a quality lever, so each app needs the probe run on its own eval.